BAA coverage for Claude Code cloud sessions, scheduled tasks that run in the cloud, and Remote Control begins only once an Owner of the Claude Enterprise organization has the feature turned on and the unified HIPAA configuration is in place. The BAA is the organization's Business Associate Agreement with Anthropic. Enabling these features is a separate step from applying the setting, because the unified HIPAA configuration turns none of the three on by itself.